Running Claude Code on a remote machine from the Claude Desktop app became a generally available capability, according to an announcement that Anthropic posted on its claude.com changelog. The remote machine is one that the user manages, and the session is started from the app's Code tab. The capability that became generally available is called SSH sessions.